**Q: We still use fast mode on Opus 4.8 in Claude Code. Once it's retired, I figure requests just drop back to regular Opus 4.8 and run slower. True?**

A: No, they will fail. The Claude Code 2.1.316 changelog deprecated fast mode for Opus 4.8 as of October 30, 2026, and says it will be removed on November 30, 2026. After removal, fast mode requests on Opus 4.8 return an error and do not fall back to standard Opus 4.8. To keep the speedup, the changelog says to migrate to Opus 5.5.